**Reusing an Opus fallback config for Sonnet traffic**

*We already list `claude-opus-4-8` as the fallback for our Opus calls. Can I paste the same entry into the Claude Sonnet 5.5 and 5.6 requests?*

That entry isn't permitted there. The Claude Sonnet models fall back only within the Sonnet family. A Claude Sonnet 5.5 request has exactly one permitted fallback model, `claude-sonnet-5`. A Claude Sonnet 5.6 request has two, `claude-sonnet-5-5` and `claude-sonnet-5`.

If you want one entry for both versions, `claude-sonnet-5` is the ID they share. The restriction covers `fallbacks` lists and retries that redeem fallback credit. Should you really need an Opus model to answer after a Sonnet refusal, write your own retry with no credit token, which can go to any model.